**Where do I see how many tokens my Managed Agents dream consumed? I need to reconcile it against the bill.**

Read the `usage` field on the dream resource, which is spelled `Usage` in the C# and Go SDKs. It reports the exact token totals for the job. A dream, the research-preview Claude Managed Agents job that rebuilds a memory store from past sessions, is billed at the selected model's standard API token rates. With the Python SDK:

```python
dream = client.beta.dreams.retrieve(dream.id)
print(dream.usage.input_tokens)
```

The field updates while the dream is `running`. If you canceled the dream, the figures might keep moving for a few seconds, so poll until they stabilize before recording a final count.